# Support reply: "What do I put in the model field on Claude Platform on AWS?"

Thanks for sending your configuration. The value in it is a Bedrock-style ID with an `anthropic.` prefix. Claude Platform on AWS uses neither those prefixes nor Bedrock-style ARNs. Its model IDs are exactly the ones the first-party Claude API uses, so `claude-sonnet-5-6` or `claude-haiku-4-5` is the whole value.

These are the IDs you can choose from, by family:

- **Claude Fable:** `claude-fable-5-2`, `claude-fable-5-1`, `claude-fable-5`
- **Claude Opus:** `claude-opus-5-6`, `claude-opus-5-5`, `claude-opus-5`, `claude-opus-4-8`, `claude-opus-4-7`, `claude-opus-4-6`, `claude-opus-4-5`
- **Claude Sonnet:** `claude-sonnet-5-6`, `claude-sonnet-5-5`, `claude-sonnet-5`, `claude-sonnet-4-6`
- **Claude Haiku:** `claude-haiku-5-5`, `claude-haiku-4-5`

One entry carries a warning. Claude Opus 4.5 (`claude-opus-4-5`) is still listed but is deprecated.

You also asked whether going through AWS changes a model's limits or dates. The context window of each model is the same size as on the first-party Claude API. Deprecation and retirement follow the first-party lifecycle schedule, so the dates published for the Claude API apply to you as well. When a new model launches on the Claude API, it typically becomes available on Claude Platform on AWS the same day.